**Do Claude API invoices get emailed? Can't find mine.**

They do. After each charge for Claude API and Console usage, Anthropic automatically emails the invoice to your registered billing email address, so you don't have to request it. To dig up a past one, search that inbox for the subject line "Your receipt from Anthropic." The subject says "receipt", so a search for the word "invoice" may miss it. Also check that you're looking in the right mailbox: the message goes to the billing email address registered on the account, and if that address belongs to a colleague or a shared finance inbox, the email will be there.